**Which numbers should I look at before unified Claude arrives?**

*There's a lot of data in our Claude Enterprise account and I don't know where to begin. What's worth checking before chat and Claude Cowork merge for our members?*

Start with what could shift after the move to unified Claude. Five questions make a good starting set:

- How much does the organization spend on Claude?
- How is that spend spread across members?
- How agentic is the work? Agentic work is where Claude runs code or works with files and returns finished work.
- What is the spend going toward?
- Is anyone reaching a spend limit?

Add questions of your own as they come up. The answers let you decide where your spend controls need to change and where they can stay as they are.